Out on the trail, birdwatchers hear a field-guide app's answers read aloud through earbuds. "What does a wren eat?" gets a quick reply from Claude Sonnet 5, but "why are warblers declining here?" produces a long analysis that nobody wants to stand through.

Claude Sonnet 5 calibrates response length to the complexity of the task and has no fixed default verbosity. Simple lookups usually get shorter answers and open-ended analysis usually gets longer ones. A product that depends on a certain style or verbosity, as this spoken guide does, might need its prompt tuned.

To shorten output, the developer can add an instruction such as this to the prompt sent through the Claude API:

```text
Provide concise, focused responses. Skip non-essential context, and keep examples minimal.
```

If a specific habit such as over-explaining persists, further instructions can target it.